**Getting a Claude Tag pairing code from Slack**

The dialog for pairing a new Slack workspace with Claude Tag asks for a code, and Claude supplies it inside Slack. Start by picking a channel that belongs to the new workspace alone, since guest and shared channels are places where Claude can decline to answer. Post either at the top level or in a thread where Claude has no work in progress, and add nothing else to the message. The text to send is `@Claude connect`.